Style Advisor, J.Crew's AI stylist built with Claude, starts every recommendation from looks that J.Crew stylists created for the brand's catalog shoots. It shows those looks in photos so that customers see the full outfit. According to Anthropic's November 12, 2026 article, the recommendations stay consistent with J.Crew's styling point of view because every look comes from J.Crew's stylists.